Getting a summary of findings from a long agentic task, instead of a step abandoned in the middle, requires the model to see its limit approaching. Supported models, claude-sonnet-5-5 among them, can be shown a live count of the tokens that remain for the whole loop, and they use it to prioritize and to finish gracefully. The developer supplies the starting number, which guides the model as advice. On Claude Platform this mechanism is called a task budget, a beta feature enabled with the header `task-budgets-2026-03-13`.